In his first week at a billing office, a trainee sees three shapes of code on the same claim: some are all digits, some end in F, and some start with a letter. He wants to know how to tell them apart and what each one is for.

The procedure-coding skill in Anthropic's anthropics/healthcare repository sorts them into two code sets. CPT codes are five digits and cover physician services, procedures and quality measures. The ones made of four digits plus F are also CPT, namely Category II tracking codes. A code made of one letter followed by four digits is HCPCS Level II, the set for supplies, devices and non-physician services that CPT does not cover.

The trainee can therefore read a code by its shape: five digits or four digits plus F means CPT, and a leading letter means HCPCS Level II.